**Claude for Word: recognized document patterns**

Claude for Word, the Microsoft Word add-in for Pro, Max, Team, and Enterprise plans, recognizes common document patterns when it reads a file. These include multi-level legal numbering, defined terms, cross-references, and standard contract structures. Recognition of these patterns comes with a caution: users should verify that the outputs match their specific requirements and their firm's standard positions.